**Beyond syntax, can anything get an `allowed_domains` entry rejected in Claude Managed Agents?**

Two things can. First, the API rejects a domain in a `web_search` or `web_fetch` `allowed_domains` list that Anthropic's crawler is not allowed to access. This check runs when you create or update an agent, or create or update a session that supplies `tools`.

Second, in a cloud environment with `limited` networking, session create and update check `allowed_domains` against the environment's `allowed_hosts`. An enabled web tool's entry outside `allowed_hosts` causes a 400 error; add the host there or remove the entry. `docs.example.com` is within `["docs.example.com"]` or `["*.example.com"]`, but not `["example.com"]`. `unrestricted` networking and self-hosted environments do not limit these tools. Managed Agents uses the beta header `managed-agents-2026-04-01`.